**When an edited `.env` isn't picked up after a provider switch**

Restarting a Docker Compose install of self-hosted Claude Managed Agents leaves edits to `.env` and `docker-compose.yml` unread. This matters when you move model calls to another inference provider, such as Amazon Bedrock. That move consists of putting the `inference` settings in the server's settings file, supplying the provider's credential, restarting the servers, and then checking the provider. If supplying the credential touched either of the two files, replace the restart with `docker compose up -d`.